Application control on a Windows device can block the per-user OpenSSH client that `sshClientPath` names under `%LOCALAPPDATA%\` for Claude Desktop 4.4212.0 or later. When the client is blocked, Claude Desktop's built-in SSH client tries the connection, and `ssh.log` in the logs directory says that the program gave no answer. If the `ssh-keygen.exe` beside the client is blocked as well, the connection fails. The setup for a per-user client includes allowing both files in the application control policy.